A team lead already pays for Copilot, and one of her developers asks why they would need Claude Code as well, since both seem to be AI that writes code. His current task is renaming a function used in fifteen files and then confirming that the tests still pass, and line suggestions haven't shortened it much.

The two tools do different jobs. Copilot autocompletes lines. Claude Code is an agent: it reads files, runs commands and makes edits across multiple files.

For the rename, that means the developer can describe the goal to Claude Code and let it read the affected files, change them and run the test command. Permission prompts gate the edits and shell commands, so he approves those steps along the way.